**I need to modify an agent that already exists in Claude Managed Agents. Is there an `agents.versions.create` for that, or do I make a new agent?**

You need neither. Call `client.beta.agents.update` in Python or TypeScript, or `client.Beta.Agents.Update` in Go. The versions resource is for reading and its one method is `list`: `client.beta.agents.versions.list`, which Go spells `client.Beta.Agents.Versions.List`.

The rest of the agent surface is `create`, `retrieve`, `list` and `archive` (Go: `New`, `Get`, `List`, `Archive`). If you were considering replacing the agent and retiring the old one, know that agents have no `delete` and that `archive` can't be undone. An archived agent is read-only, and new sessions cannot reference it.